The customer-inquiry-intake skill of the Claude for Manufacturing plugin regards variation inside one request for quotation (RFQ) as normal. Different parts in the same package can carry different delivery dates, different quantities and different certifications. The skill says its contract holds dates per line for exactly this reason, so a package with mixed dates still fits in one inquiry with several line items.